A governance coordinator at a public company has seven directors waiting for the record of last month's meeting. He hopes the drafting tool can mark the document final and email it to all of them tonight.

The board-minutes skill in Anthropic's corporate-legal plugin does neither. It does not finalize minutes, because the draft requires attorney review before circulation. It does not distribute them either: the output is for the attorney to review, edit and circulate through their own process.

The skill's pre-adoption note explains the stakes, stating that adopted minutes are the official record of board action and carry legal consequences. What Claude is told to produce is a full draft, a review checklist and flags on any placeholder sections. The coordinator passes that package to the attorney, who verifies the checklist items, makes edits and circulates the minutes in the company's usual way.